When choosing which OAuth scopes and which SDK capabilities a Zoom App asks for, the developer should limit the request to those the app actually needs and leave the rest out. SDK capabilities are the ones that authorize contextual access through `config()`. The Zoom Apps security guide in the partner-built Zoom plugin refers to this practice as the principle of least privilege.